**Q: Large MCP results arrive in `tool_use_result` with parts missing. What are the caps?**

Version 0.3.295 of the TypeScript Claude Agent SDK set these for MCP tools:

- A result `_meta` over 1,048,576 JSON characters is left off, except for SDK-server tools.
- Text blocks' `_meta` that totals over 65,536 is left off too.
- When a long result is saved to a file, or cut because it could not be, text past 500,000 characters is dropped, with a note of how much.

For MCP Apps tools, `structuredContent` or `_meta` over 8,388,608 JSON characters is left off. After the same release, a `_meta.ui` with no `ui://` resource no longer lifted the ordinary caps.